Broad information gathering on the web can be scored by checking a table with many rows for completeness and accuracy. The benchmark built on that approach is WideSearch, published by Wong et al. in 2025. Anthropic used it among the tests behind its Claude Platform cost and intelligence measurements, covering 200 problems and repeating every configuration 3 times.